**After the Zoom design-mcp-workflow skill picks a route, the design is finished, correct?**

Not quite. The workflow in this skill, from the partner-built Zoom plugin in anthropics/knowledge-work-plugins, has five steps, and routing occupies steps two through four. The fifth and last step reads: "Call out transport, auth, and client capability assumptions explicitly." Claude is therefore told to state what a Zoom MCP design takes for granted in three areas: the transport, the authentication, and what the MCP client is capable of. The step matches one of the skill's listed common mistakes, which is ignoring client transport support and auth requirements.